# Code review: symlinking CLAUDE.md to AGENTS.md for Claude Code

**The change.** A pull request makes `CLAUDE.md`, the project instruction file for Claude Code, a symlink to the team's shared `AGENTS.md`. The author ran:

```bash
ln -s AGENTS.md CLAUDE.md
```

**Comment 1: the silent command is fine.** You mentioned that nothing was printed. `ln -s` produces no output when it succeeds, and Claude Code reads `CLAUDE.md` through the link.

**Comment 2: edits go to the target.** Claude Code's Edit and Write tools refuse to write through a symlink. The refusal points Claude at the link's target, so instruction changes get made in `AGENTS.md`.

**Comment 3 (blocking): two teammates clone this repository on Windows.** A symlink is the wrong choice when anyone who clones works on Windows. Creating one there takes Administrator privileges or Developer Mode. Git also checks a committed symlink out as a plain text file unless `core.symlinks` is enabled, so those clones would get a one-line `CLAUDE.md` where the instructions should be.

**Requested change.** Replace the link with a regular file that imports `AGENTS.md`. A symlink only fits when no Claude-specific content is needed, and you wanted a billing rule for Claude. Such instructions belong underneath the import:

```markdown
@AGENTS.md

## Claude Code

Use plan mode for changes under `src/billing/`.
```

**Before merging.** Open a new Claude Code session, run `/context all`, and look for `CLAUDE.md` under **Memory files**. The same check applies to both the symlink and the import.